**Confirming that a runner hit its process limit**

If you suspect that sessions on a Claude Code self-hosted runner (public beta for Team and Enterprise plans) were refused new processes or threads by the cgroup limit held in `pids.max`, the evidence is in the kernel log on the host. Only the first refusal in each cgroup is recorded, which means the entry may be far back and the entire log needs searching. Using `dmesg`, for example, find a line that includes a cgroup's path and the text `cgroup: fork rejected by pids controller in`.